A data engineer keeps getting asked to confirm each Outlook draft that Claude creates from her coding session, while a colleague at another company approved it once and was done. Both use the local Microsoft 365 connector in Claude Desktop 20.12914.0 or later, which supports approvals that last for more than one call.

In a Code session, Claude still asks before every call to a write tool in two cases:

* The session is on an SSH host that runs a Claude Code version earlier than 2.1.301.
* The administrator's `toolPolicy`, which sets approval states in the connector entry, allows the tool only by a wildcard such as `outlook_*`. In a task, the prompt then offers **Allow for this task** as the longest approval.

She should check the host's Claude Code version, then ask her administrator how the policy covers `outlook_create_draft`.